Members figure in three tool names, `get_member_detail`, `get_member_impact_chain` and `get_member_scores`, while teams figure in `get_team_detail` and `get_team_goal_detail`. The same tool list holds `get_score_history`, `get_evaluation_detail`, `get_plan_detail`, `get_company_research`, `get_value_barrier_detail` and `get_great_detail`. These are among the 44 read-only tools reported for the Find Your Great connector, which gives Claude access to a user's record of what they worked on, decided and changed.